Annelies, a product manager at a software company in Rotterdam, is writing an internal briefing on the Claude API. Her draft has two blanks: where in the world the models physically run, and what Anthropic does if a government comes asking about a user.

Both topics have articles in the Anthropic Privacy Center (privacy.claude.com). She should open the Commercial Customers collection, which is the one for the API, the Console, and the Team and Enterprise plans.

For the first blank, "Where are your servers located? Do you host your models on EU servers?" covers server location, including the question of EU hosting. For the second, "What is Anthropic’s policy for handling governmental requests for user information?" sets out Anthropic's policy on such requests. Annelies can fill in her briefing from those two articles and cite them by title.